# Worked example: two Monitor inputs in the TypeScript Agent SDK

A developer wants Claude to react to new lines in a server log, and later to messages from a build feed. The built-in `Monitor` tool suits both jobs, because it runs a source in the background and pushes each event to Claude without polling.

```typescript
import type { MonitorInput } from "@anthropic-ai/claude-agent-sdk/sdk-tools";

const logWatch: MonitorInput = {
  description: "Follow the server log",
  timeout_ms: 600000,
  command: "tail -f server.log",
};

const feedWatch: MonitorInput = {
  description: "Follow the build feed",
  timeout_ms: 3600000,
  ws: { url: "wss://builds.example.com/feed" },
};
```

**Why two objects?** A call must provide exactly one of `command` or `ws`. `logWatch` yields an event for every line the script writes to stdout. `feedWatch` opens a WebSocket and yields an event for every text frame, and it needs Claude Code v2.1.195 or later. Besides `url`, the `ws` object may hold `protocols`, an array of strings.

**How long do they last?** `timeout_ms` sets the deadline in milliseconds. `logWatch` ends after 600000 ms. `feedWatch` asks for 3600000, the largest accepted value, but the effective deadline never passes 1800000, so it is shortened to 30 minutes. When a watch reaches its deadline, it ends and Claude receives one notice, after which it can begin a new watch.

**Could `timeout_ms` be left out?** A tool call without it validates and uses the default of 300000. The exported `MonitorInput` type still declares the field as required, because the schema fills in that default.

**What permissions apply?** The `tail` command in `logWatch` falls under the same permission rules that govern the `Bash` tool.